Zero isn't a valid value for `limits.event_stream_idle_timeout` on a self-hosted Claude Managed Agents server, because the setting must be greater than zero. It defines how long a client's event stream can go without an event before the server closes that stream. The default is `10m`, and the matching environment variable is `CMA_LIMITS__EVENT_STREAM_IDLE_TIMEOUT`. A longer duration keeps quiet streams open for more time.